**Which pricing and risk numbers does the LSEG portfolio review pull per bond, and what rolls up to portfolio level?**

In its pricing step, the `/review-fi-portfolio` command of the LSEG Financial Analytics Plugin (in anthropics/financial-services) tells Claude to call the `bond_price` tool with all of the identifiers. From the results, Claude is to extract each bond's clean and dirty price (without and with accrued interest), yield, duration, convexity, DV01 and currency. DV01 is the change in value for a one basis point move in yield. Four figures are then aggregated for the portfolio as a whole: weighted yield, weighted duration, total DV01 and total market value.